# From Folder to Model: How Sandbox Skills Are Discovered on Amazon Bedrock

In Claude Managed Agents on Amazon Bedrock, a sandbox skill is a folder of skills for the session's sandbox. The stages below follow such a folder until the model learns what it contains.

**1. The folder is specified.** It is described with `BetaManagedAgentsSandboxSkillParams`, which takes the form of either `BetaManagedAgentsSandboxPathSkillParams` or `BetaManagedAgentsS3MountSkillParams`. API responses return it as `BetaManagedAgentsSandboxSkill`, meaning a `BetaManagedAgentsSandboxPathSkill` or a `BetaManagedAgentsS3MountSkill`.

**2. The layout decides what counts as a skill.** When the folder itself holds a `SKILL.md` file, the whole folder is one skill. When it does not, every direct subfolder holding a `SKILL.md` file is a skill.

**3. The `bash` settings decide whether a list is given.** The model receives a list of the skills only if the session's agent has the `bash` tool enabled. No other agent's `bash` settings matter: those of the session's agent apply to every agent in its `multiagent` roster.

**4. The service builds the list.** It does so by running a fixed command in the sandbox, and the client is never asked to confirm that command.

**5. The list arrives, or it does not.** It can be missing if the sandbox is slow to start. It can also be missing if the `bash` settings change to allow it only after the session's first model request. In that case the model has nothing but the folder's path and has to find the skills itself.